# Questions and answers on forking the Long-Horizon Coding Agent demo

These answers concern Anthropic's Long-Horizon Coding Agent demo, which turns GitHub issues into full-stack applications with AWS Bedrock AgentCore and the Claude Agent SDK. The repository was built for AWS re:Invent 2025, is archived and receives no updates. The details come from the deployment checklist for new forks in its LEARNINGS.md.

**Which platform is the agent's container image built for?**
It is built for `linux/arm64`. The platform is set with a flag on the build command, where `<ECR_URI>` is the ECR repository URI:

```bash
docker build --platform linux/arm64 -t <ECR_URI>:latest .
```

**Where do the screenshot and preview settings come from?**
The CDK stack outputs supply them. Four GitHub repository variables are filled this way: `SCREENSHOTS_BUCKET_NAME`, `PREVIEWS_BUCKET_NAME`, `PREVIEWS_CDN_DOMAIN` and `PREVIEWS_DISTRIBUTION_ID`.

**Which labels must exist on the target repository?**
Three are required, each with its own color. `agent-building` is yellow, `agent-complete` is green, and `tests-failed` is red.

**What should the labels do during the first run?**
After the "Agent Builder" workflow is started for an issue, the checklist asks the operator to watch that `agent-building` stays in place for longer than 30 seconds.

**What if `agent-complete` shows up almost at once?**
A switch from `agent-building` to `agent-complete` within 7 seconds is the case that the checklist singles out. For that situation it refers the operator to the debugging tip in Part 2 of LEARNINGS.md.